A high-volume classification, extraction or routing workload running on `claude-haiku-5-5` can draw on 15 advisor models through the Claude API's beta advisor tool, which lets the executor doing the work consult an advisor for strategic guidance. The options are Haiku 5.5, three Sonnet models (5.6, 5.5, 5), five Opus models (5.6, 5.5, 5, 4.8, 4.7) and Fable and Mythos at 5.2, 5.1 and 5. Claude Opus 4.6 and Sonnet 4.6 are left out. A Claude Sonnet 5 (`claude-sonnet-5`) executor has exactly the same choices as Claude Haiku 5.5.